Residents of a property management firm's apartment buildings report leaks, lost keys and rent questions through a help desk. The firm's developer has Claude labeling each message correctly on her laptop, yet nothing connects that script to the help desk, and she asks what shape the connection should take.

Her next step is an architecture decision: how the Claude-based ticket routing script fits into the larger ticket routing system. Two designs are available.

- **Push-based:** the help desk sends a webhook event (a notification from one system to another) to her routing service, which classifies the intent and routes the ticket.
- **Pull-based:** her code fetches the latest tickets on a schedule and routes them at that time.

Both designs require wrapping the script in a service, and the APIs that her help desk offers determine which design she can choose.